**Minimal Python request with a tool?**

*Taking the Claude Academy course on Claude with Google Cloud's Vertex AI. Need the shape of a first tool-enabled call.*

The course builds a `messages` list with one user message asking for the time, then calls `client.messages.create()` with a tool schema attached:

```python
messages = []
messages.append({
    "role": "user",
    "content": "What is the exact time, formatted as HH:MM:SS?"
})

response = client.messages.create(
    model=model,
    max_tokens=1000,
    messages=messages,
    tools=[get_current_datetime_schema],
)
```

Four arguments go in: `model`, `max_tokens=1000`, the `messages` list, and `tools`. The `tools` list contains `get_current_datetime_schema`, a JSON schema describing the `get_current_datetime` function that Claude can call to answer the question.